Three practical questions come up when a scientist brings AI into research. How can an AI help analyze sensitive data that is never shared with it? How does one request an answer that can be verified, with code, assumptions and sources laid out? And once an entire workflow has been handed over, how is the result tested for trustworthiness? Claude Academy teaches each of these abilities in its beta course for life scientists, AI Fluency for Scientists.